Repeating the identical request is the remedy when a version upload to an existing plugin was stored by the Claude Plugins API but its skills were left unregistered with claude.ai. Honor a `retry-after` header first when one is present. An unfinished content scan (`processing`) does not stand in the way, and neither does `x-should-retry: false` on that initial error. This is the `registration_pending` case for Create a version, and the saved version's ID comes back as `details.plugin_version_id`.